Managing QuickBooks business workflows or production accounting data is a different job from onboarding a developer and setting up API access. One plugin in the Claude marketplace on claude.com draws exactly this line in its description: it is designed for the onboarding and setup work and is not designed for the workflow or production data work. The plugin with that boundary is Intuit Developer.